# How to fill a Claude Tag access bundle

Claude Tag is Claude working in your team's Slack channels, available on Team and Enterprise plans. An access bundle packages what Claude Tag can reach so that it can be attached to the organization, a workspace, or a channel.

**1. Open the bundle.** Click it on the Claude Tag admin page. Its page has three parts:

- `What's in it` holds connections (listed as connectors), repositories, domains, and plugins.
- `Where it applies` shows every place the bundle reaches.
- `Instructions` is text that rides along wherever the bundle applies.

**2. Read `Where it applies` first.** Check it before you edit any shared bundle, so that you know which places the change touches.

**3. Add connections.** Every item goes in with `Add`. For a connection, pick a service, or choose `Custom connector` for anything that has an API.

**4. Narrow each connection.** The connection's `Edit` can limit what it may do by HTTP method and by path.

**5. Add domains for hosts that need no credential.** A domain entry lets a host through with no credential attached. Enter the host, and include a port if the service isn't on 443. The entry permits only read requests until you change its methods.

**6. Start read-only.** The recommended pattern is to grant read broadly and write narrowly. Read-only connections across the tools your teams work in make a sound day-one default. Give write access through a team's bundle, only where you want Claude Tag changing things, and revisit those grants as it earns trust.